**Q:** Odd one: the Anthropic Rust SDK didn't retry a 5xx response, though I understood server errors were retried. And on other calls the pause between attempts varies. What's going on?

**A:** Check the response headers. When a response includes `x-should-retry`, with a value of `true` or `false`, the SDK obeys that header instead of the status code. A 5xx marked `x-should-retry: false` is therefore not retried, even though 5xx errors normally are.

The pause comes from a second header. If `retry-after` is present, the SDK waits as long as it says. Otherwise it falls back to a short exponential backoff, meaning that the wait grows from one attempt to the next. By default there are up to two retries, adjustable with `max_retries()`. The Rust SDK is in beta.